A coding-assistant platform routes each corporate customer's requests through a gateway. To downgrade one customer, a developer proposes stripping the customer identifier from outgoing calls and leaving the routing alone. That gets both parts backward.

On Claude Platform, moving a customer's traffic off Enterprise Frontier Safeguards (EFS) is a change of workspace. The platform sends the customer's requests through the workspace without EFS, and it keeps sending the customer's user profile ID with those requests. The gateway change is therefore to switch the destination workspace and preserve the ID.

The destination differs in one case. For a customer who is moving to zero data retention (ZDR), the platform uses the workspace for ZDR traffic, unless the rules for stopping ZDR apply to that customer.